**Security Guidance**, Anthropic's code review plugin for Claude Tag, inspects the code changes in the session's repository at three points: when Claude commits, when Claude pushes, and when Claude finishes a reply. The review checks for vulnerabilities like injection, cross-site scripting, and hardcoded secrets. Afterward, Claude either addresses the findings or reports them in the Slack thread. The review happens only in channels where the plugin is on, as it is off by default, and a finding does not stop the commit or push.